**Q: Can Claude give me real tracked changes in Word? And can it see earlier rounds in iManage?**

Two connectors handle these jobs when you do contract redlining in Claude Cowork. The Microsoft 365 connector drafts redlines as tracked changes in the Word file and saves to SharePoint. The iManage connector works on the reading side: it reads the incoming draft, prior redlines and your precedent library from the matter workspace. Each tool you want Claude to use needs its own connector, so add both if you want both capabilities. You control the permissions and access.